**`message.content[0].text` in the Anthropic Python SDK**

`message.content[0].text` is the expression that reads Claude's generated text from a message returned by `client.messages.create(...)` in the Anthropic Python SDK. The message's `content` holds content blocks, index `0` selects the first block, and `text` is that block's string. The expression applies when the first block is a text block (`TextBlock`). Printing it also reveals the point at which a truncated reply cuts out.

```python
# message comes from client.messages.create(...)
print(message.content[0].text)
```